The person who owns the budget for a Claude Enterprise deployment needs to hear about the point where spend settings start. That point is the model each group begins its conversations on, since models use tokens differently and members mostly keep whichever model appears when a task begins. An admin should therefore notify the budget owner when assigning a starting model to a custom role, a setting known as a per-role default model.